**Q: I've never written a Zoom Video SDK bot before. In what order do the startup calls happen on Linux, from nothing to being in a session?**

The Zoom plugin's complete Linux bot example, in anthropics/knowledge-work-plugins, starts up in four steps. It creates the SDK object with `CreateZoomVideoSDKObj()`. It then initializes it with a domain, logging options and heap memory modes for raw data. Third, it registers a delegate, the class that receives event callbacks. Last, it joins using a `ZoomVideoSDKSessionContext`, here named `ctx`, that holds the session details.

```cpp
IZoomVideoSDK* sdk = CreateZoomVideoSDKObj();

ZoomVideoSDKInitParams init_params;
init_params.domain = "https://zoom.us";
init_params.enableLog = true;
init_params.logFilePrefix = "bot";
init_params.videoRawDataMemoryMode = ZoomVideoSDKRawDataMemoryModeHeap;
init_params.shareRawDataMemoryMode = ZoomVideoSDKRawDataMemoryModeHeap;
init_params.audioRawDataMemoryMode = ZoomVideoSDKRawDataMemoryModeHeap;
sdk->initialize(init_params);

sdk->addListener(new BotDelegate());

IZoomVideoSDKSession* session = sdk->joinSession(ctx);
```